**Where the calls live in the Python SDK**

A birdsong-catalog project wants Claude to run audio scripts in a hosted Linux container, and its maintainer is writing a setup guide for contributors who have accounts with different providers. The guide needs to say which calls to use and who can use them.

The fitting feature is a cloud environment, the sandbox configuration used by Claude Managed Agents. Managed Agents is a beta, identified by the beta header `managed-agents-2026-04-01`. In Python, environments are created through `client.beta.environments` and sessions through `client.beta.sessions`:

```python
environment = client.beta.environments.create(
    name="birdsong-audio",
    config={
        "type": "cloud",
        "networking": {"type": "limited", "allow_package_managers": True},
    },
)
```

Contributors can reach the beta on three platforms: the Claude API, Claude Platform on AWS, and Claude Models on Google Cloud (Anthropic managed). It has beta status on each of them.